**Could someone show a Python helper that turns Claude's click point into a real display pixel, bounds check included?**

This works for a driver on the beta computer toolset in the Anthropic Python SDK:

```python
from anthropic.tools import ToolError

SCREENSHOT_SIZE = (1280, 720)
DISPLAY_SIZE = (2560, 1440)


def to_display(coordinate: list[int]) -> tuple[int, int]:
    x, y = coordinate
    width, height = SCREENSHOT_SIZE
    if not (0 <= x < width and 0 <= y < height):
        raise ToolError(f"[{x}, {y}] is outside the {width}x{height} screenshot")
    return x * DISPLAY_SIZE[0] // width, y * DISPLAY_SIZE[1] // height
```

Call it on each `coordinate` and `start_coordinate` before acting. A point beyond the screenshot's edges gets refused with `ToolError` instead of being nudged inside, because a nudged point would click a spot that Claude never picked. Claude reads the error message and can send a corrected call.